Month-end-prep, a skill in Anthropic's Small Business plugin, tells Claude to name the ledger in the close packet, the document that a month-end close produces. A further step applies where the ledger's register, its record of transactions, was assembled from parts: Claude says which parts. The skill's example does this for Xero, writing `Xero (ledger: bills, invoices, and bank transactions)` in the list of reconciled systems.